Folder access in Claude Desktop lets a user give Claude a folder on their computer, where it can read, organize, and create files. Claude reaches those local files only while Claude Desktop is open. By default, Claude asks before permanently deleting files in connected folders. That protection has limits: it doesn't cover computer use, in which Claude operates apps by clicking and typing, and it doesn't cover the files a task keeps for itself, in the cloud or on the computer.